**Q: So to try out hookify, I can just describe a rule in plain English, trigger it, and tweak the file afterward? That's the recommended start?**

Yes, that matches the getting-started flow in the hookify plugin's help. Create your first rule with:

```
/hookify Warn me when I try to use rm -rf
```

Next, try to trigger it by asking Claude to run `rm -rf /tmp/test`, and you should see the warning. You can refine the rule by editing its markdown file, `.claude/hookify.warn-rm.local.md`, and create more rules as you encounter unwanted behaviors. For further samples, the help points to the `${CLAUDE_PLUGIN_ROOT}/examples/` directory.